**Briefing for an on-call engineer: MCP tunnels and workspaces**

MCP tunnels on Claude Platform follow access rules unlike those of most resources, and the differences explain several common reports.

*"My API key can't manage tunnels."* That is expected. Tunnel management takes an access token with the `workspace:manage_tunnels` scope, obtained through Workload Identity Federation. API keys are not the credential for it.

*"I can see a tunnel in the Claude Console but can't edit it."* Check the person's organization role. Changing tunnels in the Console requires the admin role, and organization developers have view access only.

*"The tunnel isn't in the picker."* A tunnel lives in the workspace where it was created. The MCP server picker for Claude Managed Agents offers only the current workspace's tunnels, and so does the **MCP tunnels** list in the Console. This fits the broader pattern: apart from organization-level calls such as the Admin API, each request runs in one workspace and accesses only that workspace's resources. On the Claude API the key's type and scope select the workspace, while on Claude Platform on AWS and Claude Models on Google Cloud (Anthropic managed) the request names it.

*"Our workspace has two tunnels. How can we be at the cap?"* The cap of 10 active tunnels is shared by the whole organization, so tunnels in workspaces you aren't viewing count too.

When comparing notes across teams, identify workspaces by their `wrkspc_` IDs. The Console's Workspaces page (`platform.claude.com/settings/workspaces`) has an **ID** column and includes the default workspace. List Workspaces in the Admin API returns IDs as well, but it omits the default workspace unless called with `include_default=true`.